Claude Mythos 5.2 and Claude Fable 5.2 preserve each other's reasoning, so a Claude API conversation can move between them with its thinking blocks intact. They also keep reasoning that arrives from most other models. An upgrade from Claude Fable 5.1 to Claude Fable 5.2 partway through a conversation is one such case. Two starting models break the pattern: when the conversation comes from Claude Opus 5.6 or Claude Sonnet 5.6, the switch drops that earlier reasoning.